**When joining a Zoom Video SDK session on Windows, I should set audio to connect right away so people can hear me, correct?**

No. The Zoom plugin's `video-sdk/windows` skill, in Anthropic's knowledge-work-plugins repository, flags it as important to set `audioOption.connect = false` and to connect audio after the join. The setting goes in `ZoomVideoSDKSessionContext`, the structure passed to `joinSession`, which also holds the session name, the user name and a JWT token:

```cpp
ZoomVideoSDKSessionContext session_context;
session_context.sessionName = L"my-session";
session_context.userName = L"Windows User";
session_context.token = L"your-jwt-token";
session_context.videoOption.localVideoOn = false;
session_context.audioOption.connect = false;  // Connect audio after join
session_context.audioOption.mute = true;
```

The example additionally joins with local video off and audio muted.